Back from two weeks of leave, a backend developer named Tomás tries to continue a saved conversation on his company's development server. The app reports `Claude Code on devbox had no working credentials`, and he considers restarting his laptop.

The fix is on the server. In a Claude Desktop SSH remote session, the resume error `Claude Code on <host> had no working credentials` is resolved by the user signing in again on the host. At Tomás's company, Claude Code is started on the host through a launcher named in the host's managed settings, so the sign-in to renew can be the company sign-in behind the launcher's credential. After he signs in again on the host, he returns to Claude Desktop and selects **Try again**.